# How to send an image to Claude on Vertex AI with Python

Claude's vision capabilities let you place images inside messages. Claude can then describe what an image contains, compare several images, count objects, or carry out complex visual analysis. These steps follow the Claude Academy course on Claude with Google Cloud's Vertex AI, which states that images can be included as base64 encoding only.

**Step 1: Encode the file.** Base64 represents binary data as text. Open the image in binary mode, encode its contents, and decode the result into a UTF-8 string.

```python
import base64

with open("image.png", "rb") as f:
    image_bytes = base64.standard_b64encode(
        f.read()
    ).decode("utf-8")
```

**Step 2: Build the user message.** The message content is a list of blocks. An image block carries the encoded string in its `data` field, and a text block beside it carries your question. Below, `add_user_message` is a helper function from the course that adds a user message to the `messages` list.

```python
add_user_message(messages, [
    # Image Block
    {
        "type": "image",
        "source": {
            "type": "base64",
            "media_type": "image/png",
            "data": image_bytes,
        }
    },
    # Text Block
    {
        "type": "text",
        "text": "What do you see in this image?"
    }
])
```

**Step 3: Send the conversation as usual.** Nothing about the exchange differs from a text-only one. Your server sends the user message holding both blocks, and Claude answers with a text message that analyzes the picture. For a photo of a tree, that reply might open with "I see a tall tree".